Nadia tests a gardening-advice bot with a shell script of cURL calls to the Claude API. She copied an access token into the script by hand, and she has to replace it whenever it expires.

Tokens from CLI sign-in are short-lived, and the `ant` CLI can handle renewal for her. In place of the pasted value, each request should carry this option:

```bash
-H "Authorization: Bearer $(ant auth print-credentials --access-token)"
```

Every time `ant auth print-credentials` runs, it first renews the token if the token has expired or is about to expire. Because the command sits inside the header, that check happens with each request in the script.

Renewal can fail. If `ant auth print-credentials` warns that it couldn't renew the token, Nadia signs in again:

```bash
ant auth login
```